# Troubleshooting Server Card imports in the MCP Inspector

These entries cover **Add Servers → Import from Server Card…** in the MCP Inspector web client (2.21.0 and later). A Server Card is the JSON document that describes a remote MCP server.

**Fetch finds the card, but Check on the same URL does not.**
You probably typed the MCP server's URL. **Fetch** first treats a URL as a card and, when it isn't one, tries `<url>/server-card` once. **Check**, selected with the arrow on the **Fetch** split button, has no such fallback: it runs the hosting checks on the URL exactly as given. Enter the card's own URL. A catalog URL or a domain is also accepted.

**Check ran and no server was added.**
That is expected. **Check** neither imports nor connects.

**I can't tell which address supplied the card.**
Open **Validation** in the configuration step. It names the URL that answered, beside the schema check and any warnings, such as a card fetched over plain HTTP.

**A row in the AI Catalog picker is disabled.**
An AI Catalog is a domain's list of cards. When one card can't be fetched or validated, its entry stays visible but unselectable, and the reason is shown.

**The picker has fewer rows than the catalog has entries.**
Entries that describe the same remote URL are collapsed into one.

**A row says Other domain.**
Its **Listed by** and **Hosted by** origins differ.

**Continue did not connect.**
The picker never connects; **Continue** moves on to configuration.

**The suggested name is `weather-2`.**
**Server name** is derived from the card's name, and the next free id is used when a server already has it.

**I am unsure what will be sent.**
**What will be saved** shows the URL and headers exactly as they will be saved and sent.